Students may challenge a topic by asking why they should learn it when AI can do it. An educator can prepare for that challenge by taking specific examples from their subject to Claude and building persuasive answers grounded in the discipline. Claude Academy phrases the student question as "Why learn XYZ when AI can do it?" and makes this work part of "Exploring AI's Impact on Your Curriculum", an exercise in its teaching AI Fluency course.